A fitness app generates meal plans every morning with a timed agent job. Its Python backend tells users "your plan is ready" on the run's success notification, yet users open the app and find no plan.

In Claude Managed Agents (beta), `deployment_run.succeeded` means that a scheduled run created its session. It does not report on the work the session then does. To follow that work, subscribe to the session events, such as `session.status_idled`, or fetch the deployment run to get its `session_id`. That field is `sessionId` in Java, `sessionID` in PHP, and `SessionID` in C# and Go.

The counterpart, `deployment_run.failed`, means the scheduled run did not create a session. Fetching the deployment run gives the error details. The backend should check the session itself before notifying users, and log the run's error on failure.